**Anthropic's "Build a tool-using agent" tutorial**

"Build a tool-using agent" is Anthropic's guided walkthrough for tool use on the Claude API. It constructs a calendar-management agent in five concentric rings. Every ring is a complete program that runs standalone in a fresh file, and each one introduces exactly one concept beyond the ring inside it. The progression begins with a single tool call, moves on to an agentic loop written by hand, and finishes by swapping that loop for the tool runner SDK abstraction.